**`disallowedTools` and in-process teammates**

`disallowedTools` in a subagent definition names tools that Claude Code takes away from an in-process agent team teammate spawned from that definition. In-process teammates are the ones you select and view through the agent panel. There is one exception: `SendMessage` and the Task tools that Claude Code adds (`TaskCreate`, `TaskGet`, `TaskList`, `TaskUpdate`) remain available even if the list includes them. Agent teams, where a lead session coordinates separate Claude Code instances, are experimental and need `CLAUDE_CODE_EXPERIMENTAL_AGENT_TEAMS=1`.